Noor hosts a small history podcast and has just scored three episodes on how they feel to hear, how they bond her with listeners, and how unlike other shows they are. The scores sit in a notebook, and she is unsure what to do with them.

She has finished the first half of "Your Work Through the Lens," the exercise in Claude Academy's Creative Value Lens lesson from the AI Fluency for Creative Work course. After rating Expression, Connection, and Distinctiveness, the learner takes two more steps. The first is to hunt for one mismatch between what they value and what their audience or market values. The second is to rehearse one trade-off in which pushing one dimension harder would cost another. Noor might consider whether a more experimental format would raise Distinctiveness while weakening her Connection with longtime listeners.